**Does the batch discount on Claude Mythos 5.1 cover only what I send, or the generated text too? Output is most of my bill.**

It covers both. Requests to Claude Mythos 5.1 that go through the Batch API get a 50% discount on input and on output. The base prices are $10 per million input tokens and $50 per million output tokens, so the batch rates work out to $5 and $25.

Take a job with 1 million input tokens and 4 million output tokens. At base prices it costs $10 + $200 = $210. Through the Batch API it costs $5 + $100 = $105. Using Claude Mythos 5.1 requires that your organization is verified through one of Anthropic's verification programs.